`"type": "base64"` marks the image source in Claude's Messages API that holds the picture itself: `data` is the base64 string and `media_type` names the format, such as `"image/png"`. No other source type is offered on all platforms that support Claude vision (image input). Amazon Bedrock limits each such image to 5 MB, measured base64-encoded. The block in Python:

```python
image1_data = "iVBORw0KGgoAAAANSUhEUgAAAAEAAAABCAIAAACQd1PeAAAADElEQVR4nGP4z8AAAAMBAQDJ/pLvAAAAAElFTkSuQmCC"

{
    "type": "image",
    "source": {"type": "base64", "media_type": "image/png", "data": image1_data},
}
```